**Auto-compaction in Claude for Word**

Auto-compaction is how Claude for Word, the Microsoft Word add-in on Pro, Max, Team, and Enterprise plans, manages long sessions. Longer conversations are automatically compacted into new conversations to avoid running out of context. The add-in handles this for the user, so a single conversation can span an entire workflow.